**Running `claude --chrome` when an exclusive `managed-mcp.json` is in place**

An organization that uses an exclusive `managed-mcp.json` may still want its users to start Claude Code with Chrome:

```
claude --chrome
```

Release 2.1.282 (September 24, 2026) gave administrators a managed setting that allows the two to run together, and from then on the error shown when Chrome was blocked pointed to it by name. That setting is `allowClaudeInChromeWithManagedMcp`.